Which job comes first: changing how the model reasons, or upgrading the model? The solo developer of a beekeeping advice app on Claude Sonnet 4.6 has both on her list and wants a way to retreat if hive-inspection answers slip.

Changing the thinking mode first keeps that retreat open. Claude Sonnet 4.6 and Claude Opus 4.6 take two values for `thinking.type` in Claude API requests: `"adaptive"`, with depth set by `output_config.effort`, and the deprecated `"enabled"`, with a fixed amount in `budget_tokens`. She can migrate to adaptive thinking, compare effort levels on her own evaluations, and still fall back to the budget by restoring it between turns, accepting a prompt cache miss on the next request.

Once the app moves to a Claude 4.7 or later model, such as Claude Opus 5.6, the fallback is gone: `"enabled"` returns a 400 error there.